Need the `wrkspc_` identifier of a Claude Platform workspace for a script or a request header? In a browser, open `platform.claude.com/settings/workspaces`, the Claude Console's Workspaces page, and read the ID column, which covers the default workspace as well. From code, call List Workspaces in the Admin API. The two differ on one point: the API includes the default workspace only if the request passes `include_default=true`.